A developer inherits a concert-listing scraper that turns venue announcements into schema-shaped JSON through the Claude API. The code dates from late 2025, sends the header `structured-outputs-2025-11-13`, and puts its format setting in a field that differs from the one in newer examples.

The scraper uses the beta form of structured outputs, the feature that guarantees schema conformance in Claude's responses. When it left beta on the Claude API on January 29, 2026, for Claude Sonnet 4.5, Claude Opus 4.5, and Claude Haiku 4.5, the parameter moved:

```text
Before: output_format
After:  output_config.format
```

To update, move the setting to `output_config.format` and remove the beta header, which was no longer required. Existing beta users could keep sending the header during a transition period. On that date the feature was still in beta on Amazon Bedrock and Microsoft Foundry.